Media data flows to a Zoom RTMS client only after five messages have been exchanged: `msg_type` 1, 2, 3, 4 and 7. Types 1 and 2 pass over the signaling WebSocket, where the client's request is answered with the media server URL. Once connected to the media WebSocket(s), the client asks for particular media types with type 3, and the server confirms the subscription with type 4. Type 7 is the client's Ready to Receive signal. The RTMS connection reference of the Zoom Plugin for Claude lays this out as the handshake sequence.